**Q: I need my Claude API agent to be quicker. Can I just pick the smallest, cheapest model from the price list?**

Model size and sticker price alone won't tell you which setting is fastest or accurate enough. Compare combinations of model and effort level on your own eval, and watch accuracy and output tokens as well as seconds.

In a Claude Cookbook latency eval (November 2, 2026), Sonnet 5.5 at medium effort had a shorter median task time than the cheaper Haiku 5.5 at medium, 3.5s against 4.0s, and both were less accurate than Opus 5.5 at medium. For speed, the Cookbook's recommendation is to move only jobs that need little reasoning to a smaller model. A smaller model may also pass every task in your eval and still fail a harder request later.